**Reusing one local across several repositories' approval policies**

When many repositories need the same named definition in their Claude Approvals policies, it can live in one place: the organization policy, the policy file held in the config repository. Order matters at both ends. The definition, called a local, has to be merged into the config repository before other policy files use it. On removal, the references come out first and the local is deleted afterward; otherwise Approvals refuses the files that mention it. A repository's policy file makes the reference by writing `"@name"`.